**I'm new to Conquest in Claude. I assumed the strategy features only let you view suggestions. Is that the case?**

That assumption covers only part of it. The Conquest MCP Server, which connects Conquest to Claude, does have retrieval tools for strategies: `get_strategy_suggestions` and `get_strategy_annotations`. It also includes `apply_strategy`, `set_strategy_enabled` and `update_strategy_settings`, whose names refer to applying a strategy, setting whether it is enabled and updating its settings. The Claude marketplace listing names applying SAM strategies as one of the server's uses, SAM being Strategic Advice Manager®, Conquest's AI expert system.